**What the server leaves to you during a repository session**

A self-hosted Claude Managed Agents server clones a Git repository into a session's sandbox and relays the agent's Git traffic. The product needs access first: ask your Anthropic account team, or, if your Claude Console organization already has it, sign in at https://platform.claude.com and switch to that organization. Once sessions are running, several duties remain with the person who directs the agent.

The first is naming the destination. The server doesn't announce which branches accept pushes when the session starts. It names them to the agent only after refusing a push, so a prompt that says "push to `agent/update-readme`" avoids a refused attempt, provided that branch is allowed.

Keeping the code current is the second. A session's clone is never refreshed by the server. If teammates merge work while the session is open, the agent sees it only by fetching, so the prompt should tell it to fetch newer commits.

A third duty is to request only supported operations. Repositories are attached by HTTPS URL, and agents can't use SSH or Git LFS, push tags, or delete branches. A prompt that ends with "tag the release and remove the old branch" asks for two things that the agent can't do. Check each repository against the Git settings and limits beforehand.

Verification comes last. In the server's log, a `git push ref` line with an `outcome` of `ok` may describe a push that the Git host rejected. Inspect the branch on the host before treating the agent's changes as saved.